Kenji runs a customer support chatbot on the Claude API, and his sales colleagues chat in the Claude apps on a commercial plan. He hears that the company agreed to share its developers' coding sessions with Anthropic, and he starts drafting a plan to move the chatbot elsewhere in case its traffic is included.

He can drop that plan. The company joined the Development Partner Program, an optional program for sharing Claude Code sessions, and its scope is narrow. Anthropic is provided only with Claude Code input and output tokens from the first-party Claude API, meaning what is sent to and returned by Claude in Claude Code.

On commercial products, this data sharing does not apply to the Claude apps or to API calls unrelated to Claude Code. The chatbot's requests and the sales team's conversations therefore fall outside the program.